A much older copy of Claude Code may not recognize an option that Claude Desktop on 3P passes to it, and so it can exit the moment it is run. This situation arises when an organization's corporate launcher, its own program for starting Claude Code, runs that old version for a Code session. Unlike a rejected version that starts and is then stopped by Claude Desktop, this one ends by itself, and the user sees the following card:

```text
Your organization's launcher didn't start Claude Code
```